Formatting a free-standing object in a Claude Slides deck doesn't require a mouse. Select the object and press F6, which moves focus to the buttons floating over it, known as the formatting toolbar. Step along those buttons with the Left and Right arrow keys, or jump to either end with Home and End. Activate the one you want with Return or Space, and return to the object by pressing Tab or Escape.